On-demand compaction never executes a tool. This Claude API beta (header `compact-2026-09-04`) summarizes a conversation when a request includes the `compaction` parameter, and that request should list the same tools as the conversation's other turns. The summarization call reads those tool definitions without running any of them. What comes back is a single `compaction` block containing the summary and its signature.